# Five Mistaken Assumptions About Claude's Web Fetch Tool

Web fetch is a Claude API server tool that reads content from URLs. These assumptions about it are wrong.

**"A ZDR-eligible setup means nobody keeps the URL."** The basic version, `web_fetch_20250910`, is eligible for Zero Data Retention (ZDR), as is basic web search, `web_search_20250305`. The site's publisher, however, might still retain parameters passed in the URL when Claude fetches a page.

**"I can limit fetching to one folder."** An `allowed_domains` entry like `example.com/blog` works for web search, where it matches `example.com/blog/post-1` and anything else after that path. Web fetch looks at the domain alone, so an entry with a path matches nothing. List the bare domain:

```json
{
  "type": "web_fetch_20250910",
  "name": "web_fetch",
  "allowed_domains": ["example.com"]
}
```

**"Each subdomain needs its own entry."** The entry above, written without `https://` as domain entries should be, includes `docs.example.com` automatically. The reverse does not hold: listing `docs.example.com` excludes `example.com` and `api.example.com`.

**"The `_20260209` version runs unchanged on any model."** Models lacking programmatic tool calling require `allowed_callers: ["direct"]`, which permits only calls made by Claude itself. Omitting it on those models yields a validation error that asks for it. The rule covers `_20260209` web search too.

**"A fetched page streams in pieces."** In a server-sent events stream, the pieces belong to the call: a `server_tool_use` block that Claude calls directly begins with `content_block_start` and continues with `input_json_delta` events, just like a client `tool_use` block. The result block is delivered complete by a single `content_block_start`, without deltas.